**I assumed turning off Claude's thinking was still a beta, and only on the first-party API. We deploy through a cloud provider, so are we out of luck?**

That assumption is wrong on both counts. Turning off thinking, so that Claude answers without reasoning up front, is a stable feature. It is stable on the Claude API, Amazon Bedrock (bedrock-runtime included), Claude Platform on AWS, Claude Models on Google Cloud in both the Anthropic managed and Google managed forms, and Microsoft Foundry.

The feature is also eligible for zero data retention (ZDR), though restrictions apply to Covered Models. Each platform carries the same model rules: Claude Sonnet 5.5 takes the `between_tools` thinking type, Claude Haiku 5.5 and Claude Opus 5 take `disabled`, and those three need `high` effort or lower.